**Turning off local MCP servers in Claude Desktop**

Blocking members from adding local MCP servers to chat or Cowork in Claude Desktop comes with two side effects that administrators should expect. Plugins lose their local MCP servers, even when the organization itself distributes the plugin, and the setup step that links Claude Desktop to the Claude in Chrome extension no longer runs. All three results come from one key in the device-managed Claude Desktop policy: `isLocalDevMcpEnabled` with the value `false`.